**Porting notes: outcome field names in the Java, PHP, C# and Go SDKs**

Teams moving a Claude Managed Agents integration from Python to another SDK meet several renamed fields. These notes cover outcomes, a beta feature (header `managed-agents-2026-04-01`) in which an agent iterates on a deliverable while a grader scores it against a rubric.

*Starting the outcome.* The client sends `user.define_outcome` with fields such as `description`, `rubric` and `max_iterations`. A rubric uploaded earlier is referenced as `{"type": "file", "file_id": "file_01..."}`. The event is echoed back on receipt with a timestamp and an outcome identifier added.

| JSON name | Java | PHP | C# and Go |
| --- | --- | --- | --- |
| `processed_at` | `processedAt` | `processedAt` | `ProcessedAt` |
| `outcome_id` | `outcomeId` | `outcomeID` | `OutcomeID` |
| `scope_id` | `scopeId` | `scopeID` | `ScopeID` |

Java and PHP differ only in the case of the final letter of the two identifiers.

*Reading the verdict.* The `result` of `span.outcome_evaluation_end` is `Result` in C# and Go. Ported code should handle `interrupted`, the value produced when a `user.interrupt` event pauses the active outcome, whether or not grading had begun. A new outcome may be started afterward. An optional `user.message` directs the work in progress, and with neither event the agent keeps iterating until it succeeds or runs out of iterations.

The end event also carries `outcome_id`, `outcome_evaluation_start_id` (an empty string if the interrupt came before any start event) and a `usage` object holding `input_tokens`, `output_tokens`, `cache_creation_input_tokens` and `cache_read_input_tokens`.

*Fetching files.* `scope_id` is the Files API list filter, and it takes the session ID. The list request needs the `managed-agents-2026-04-01` header for this filter to work, so make the call through the `beta` namespace and pass the header explicitly. Each listed file is then downloaded by its ID.